**I assume the agent view list in Claude Code is just session names, and I'd have to open each one to learn anything. Is that right?**

No, each row carries more than a name. In Claude Code's agent view, the CLI screen that gathers your sessions in one place, a row shows four things: the session itself, whether it needs your input, the contents of its last response, and when you last interacted with it. That lets you tell from the list alone which sessions are waiting on you and what each one said most recently, before deciding whether to open any of them.